Program notes for a film festival are written by a Rust tool that must now reach Claude through the festival's cloud provider. The developer wants to see real setup code for that provider and has been guessing at method names.

The installed crate already contains the answer. In the Claude API Rust SDK (beta), every supported cloud platform has a Cargo feature and a client of its own under `anthropic::platforms`. The setup for each one is shown in the crate's source at `src/platforms/<module>/mod.rs`, and the crate's source sits under `~/.cargo/registry/src/` once it is installed.

Amazon Bedrock gives a sample of the pattern. `cargo add anthropic --features bedrock` enables the feature, and a client from the `bedrock_mantle` module is then built like this:

```rust
let client = anthropic::platforms::bedrock_mantle::ClientBuilder::from_env()
    .region("us-east-1")
    .build()?;
```

Models on `bedrock-runtime` only, such as Claude Opus 5.6, need the `bedrock` module instead.